**A Claude Code subagent for SQL and BigQuery work**

For delegating SQL queries, BigQuery operations, and data insights in Claude Code, Anthropic provides an example subagent specialized in that one domain. It can use Bash, Read, and Write, and it picks its model explicitly in order to get more capable analysis:

```yaml
tools: Bash, Read, Write
model: sonnet
```

Its instructions include writing efficient SQL and using the BigQuery command line tools (bq) when appropriate. The example's `name` is `data-scientist`.